**What a header-generating script must do for Claude Code**

Research engineer Chidi wrote a script that fetches a credential for his lab's data service. It prints a bare token, sometimes takes 20 seconds, and is listed in his config as `./auth.sh`. Claude Code doesn't connect.

His script is a `headersHelper`, the command Claude Code runs to generate headers for a Model Context Protocol (MCP) server, and it has three problems:

- **Output:** the command must write a JSON object of string key-value pairs to stdout, such as `{"Authorization": "Bearer abc123"}`.
- **Time:** Claude Code runs the command in a shell and gives up on it after 10 seconds.
- **Path:** Claude Code picks the working directory according to where the server was configured, so a relative path may resolve somewhere unexpected. An absolute path or a script on `PATH` avoids that.

```json
"headersHelper": "/opt/bin/get-mcp-auth-headers.sh"
```